**Q: I'd like to tell my colleague in person that we can't raise her Claude spending cap, so I don't want an automatic email going out. What does that call look like?**

Deny the request through the Claude Enterprise Admin API with `suppress_notification` set to `true`. The API is in public beta for Enterprise organizations with usage credits enabled.

```bash
curl -X POST "https://api.anthropic.com/v1/organizations/spend_limit_increase_requests/slir_01AbCdEfGhIjKlMnOpQrSt/deny" \
-H "x-api-key: $ANTHROPIC_ADMIN_KEY" \
-H "content-type: application/json" \
-d '{"suppress_notification": true}'
```

Swap in the `slir_` ID of her spend limit increase request. `$ANTHROPIC_ADMIN_KEY` holds an Admin API key with the `write:spend_limits` scope. The response is the request in status `denied`, and Anthropic sends her no email about the denial.